In the Claude Messages API, the `file_id` of a file uploaded through the Files API goes inside one of three content block types: `document`, `image`, or `container_upload`. A `document` block that points to an uploaded file looks like this:

```json
{
  "type": "document",
  "source": {
    "type": "file",
    "file_id": "file_011CNha8iCJcU1wXNR6q4V8w"
  }
}
```